A content operations lead at an outdoor clothing retailer has a busy month ahead. Old product copy needs reviewing, several pages need corrections, a seasonal launch has to go out in an orderly way, and nobody remembers which of the company's Sanity projects holds a certain sizing guide.

The Sanity connector in the Claude marketplace is presented for each of these jobs. According to its listing, it can be used to "run content audits, update documents, coordinate releases, and find anything across your projects." The copy review is a content audit, the corrections are document updates, and the launch is a release to coordinate. The missing sizing guide falls under the last item, since the listing says that finding things works across a user's Sanity projects. All of this happens directly from Claude.